`evaluated_permission` on a Claude Managed Agents (beta) tool call event is the fallback that the TypeScript reference loop uses when it has tracked no state for the call. A value of `ask` leads to a confirmation prompt for any tool type. Only an `agent.custom_tool_use` call at `allow` is run by the client. Denied and closed calls are skipped, and another value on a custom tool call raises an error. The loop needs `@anthropic-ai/sdk` 1.19.0 or later. Below, `confirm` prompts the user and `run` executes the tool.

```typescript
function nextStep(call: ToolCall) {
  const state = states.get(call.id) ?? call.evaluated_permission;
  if (state === "ask") return confirm;
  if (call.type !== "agent.custom_tool_use" || state === "deny" || state === "closed") return;
  if (state === "allow") return run;
  return () => Promise.reject(new Error(`Not running ${call.id}: its permission is ${state}`));
}
```